Technical editor Hana is reviewing a colleague's instructions for Claude and finds nearly every line starting with "You should." She needs a rule for the rewrite.

The document is a skill's SKILL.md, the required instruction file in a package that extends Claude's capabilities. The skill-creator guide, in the plugin-dev plugin of anthropics/claude-plugins-official, says to write the entire skill in imperative/infinitive form, meaning verb-first instructions, and not in second person. The language should be objective and instructional. Its example prefers "To accomplish X, do Y" over "You should do X" or "If you need to do X."

The guide's stated reason is that this style maintains consistency and clarity for AI consumption. Hana changes "You should check the totals" to "Check the totals," and she applies the same edit throughout, since the rule covers the whole skill.